Olu, who handles operations at a small accounting software firm, created an identity for a reporting bot and never assigned it anywhere. He is unsure whether it belongs to the organization's default workspace yet, and he wants it to have a developer role there.

On Claude Platform, every service account is already an implicit `workspace_user` member of the default workspace, so the bot has that membership without any action. To give it a different role, Olu adds it explicitly with the Claude API's Create Service Account Workspace Member endpoint, using the default workspace's ID in the path:

```
POST /v1/organizations/workspaces/{workspace_id}/service_accounts
{"service_account_id": "svac_01SDCCSbTxrXDpWc1phhtcfK", "workspace_role": "workspace_developer"}
```

Adding it explicitly assigns the chosen role. The call requires an OAuth access token with the `org:admin` scope; an Admin API key won't be accepted.